**Where the text and filename appear in a Compliance API project document response**

*Question:* I figured the Compliance API would hand me a download link for a project document and I'd make a second request for the file. Is that how it works, and where do I get the file's name?

*Answer:* The text arrives in the same response. When you call the Claude Compliance API's `GET /v1/compliance/apps/projects/documents/{document_id}`, the `content` field is a string containing the document's text, and the `filename` field is a string containing its filename. For a document named `design-notes.txt`, those two fields look like this:

```json
{
  "content": "# Design notes\n\n- Item one\n- Item two\n",
  "filename": "design-notes.txt"
}
```

The full response also includes `id`, `created_at` and `user`.